**Q: I'm new to this and I keep getting pulled into meetings. If I stop the anthropics/healthcare clinical-trial-protocol skill halfway through a protocol, I assume I can pick it up later instead of starting over. Is that right?**

Yes. The clinical-trial-protocol skill is designed to survive user interruption. All progress is saved in waypoint files, which are the JSON and markdown files that the skill stores in a `waypoints/` directory. You can resume at any time by restarting the skill. The workflow then detects which steps are already complete and continues from the next one, so finished steps are skipped rather than repeated. The skill's instructions describe the outcome of an interruption as "No data loss."